Moving a client's current holdings into a recommended investment strategy can carry tax implications, and an advisor may want to examine them while the move is still a proposal. Evaluating those potential tax implications of a portfolio transition is the first use named for a connector in the Claude marketplace that is open only to existing 55ip clients. That connector is J.P. Morgan Asset Management (55ip).